Approximately 3.5 English characters is how much text one unit of model input or output covers on earlier Claude models, so 350 English characters come to roughly 100 units. The unit in question is the token. The estimate is for English and for Claude models that came before the newer tokenizer used by Claude Mythos Preview and by Claude 4.7 and later models.